**Q: I thought prompt caching and PDFs needed beta headers in the Anthropic Rust SDK. Which ones should I keep?**

Delete those two. As a breaking change, version 0.2.0 of the Anthropic SDK for Rust (2026-12-16) removed deprecated beta header values. Take these out of your requests: `message-batches-2024-09-24`, `prompt-caching-2024-07-31`, `pdfs-2024-09-25`, `token-counting-2024-11-01`, `token-efficient-tools-2025-02-19`, `extended-cache-ttl-2025-04-11`, `cache-diagnosis-2026-04-07` and `ce-user-management-2026-07-13`.

Two values are exceptions. `files-api-2025-04-14` and `skills-2025-10-02` select the beta response shapes, so pass them as strings until you have followed the Files API and Skills migration guides.